**Q: If I hook Claude up to Cashfree, it only sees my payments, right? Refunds and settlements would still mean opening the dashboard?**

No, the reach is wider than payments. According to its Claude marketplace listing, the Cashfree connector gives Claude access to merchant dashboard data that includes payments, orders, refunds, settlements, payouts, payment links, reconciliation reports, transaction activity and workflows. Refunds and settlements are both named in that list. The listing says you can access this data instantly and without jumping between tools or dashboards, so by its description a question about a refund or a settlement can be asked in the conversation with Claude.